Programmatic, granular access to an organization's historical API usage and cost data is what the Usage and Cost API (legacy, for Claude Console organizations) provides. The data resembles what the Claude Console displays on its Usage page, `platform.claude.com/spending/api-usage`, and its Cost page, `platform.claude.com/spending/cost`. Because it arrives through an API, it supports deeper analysis than the Console offers.